`clear_tool_uses_20250919`, the Claude API's tool-result clearing edit (beta `context-management-2025-06-27`), has no prompt to tune. This sets it apart from compaction, which summarizes the context, and from the memory tool, which stores notes across sessions. Three of its settings are numeric: `trigger` for the context size at which clearing fires, `keep` for how many recent tool results survive, and `clear_at_least` for the minimum tokens cleared. The fourth, `exclude_tools`, is a list that exempts specific tools from clearing.